**Q: I'm new to this. If the Claude Security plugin finds a hole in my code, how does the fix get in there?**

You put it in yourself. Besides finding and verifying vulnerabilities, the Claude Security plugin for Claude Code (in beta as of Jul 22, 2026) can draft fixes, and it delivers them as patch files, meaning files that describe the proposed code changes. Reviewing each patch is your job, and so is applying it. If a scan confirms a SQL injection, for instance, the plugin can write a patch for it, and you then read that patch and apply it to your repository.